**New to Claude Code administration here. How picky is the marketplace allowlist when it compares what a user adds to what I listed?**

Very picky. `strictKnownMarketplaces`, the managed-settings allowlist, lets a user add a plugin marketplace only when its source matches one of your entries exactly. Three kinds of entry are exempt: `github` entries with an owner wildcard such as `acme-corp/*` (v2.1.223 or later), and `hostPattern` and `pathPattern` entries, which match by regex.

For the git-based source types, `github` and `git`, the comparison also covers the optional fields. The `repo` or `url` value has to be identical. The `ref` has to be identical or undefined on both sides, and the same goes for `path`. An entry that omits one of those fields doesn't accept a source that sets it.